The key set file of a self-hosted Claude Managed Agents deployment is used twice during Keycloak realm setup:

1. On the **JWT Authorization Grant** identity provider, which is configured with the deployment's issuer URL, the administrator turns off **Use JWKS URL** and pastes the key set into **Validating public key**.
2. On the client that represents the deployment, the administrator opens the **Keys** tab and imports the same set as a **JSON Web Key Set**.

Both entries are part of accepting the deployment's workload authorization grants.